Devon is writing a small script that records which command broke and why, and he needs to know what Claude Code will hand it. A `PostToolUseFailure` hook, which runs after a tool that started executing fails, receives JSON with the same `tool_name` and `tool_input` fields that `PostToolUse` gets. The error details sit at the top level: `error` is a string describing what went wrong, while `is_interrupt` and `duration_ms` are optional. When the failing tool is an MCP tool, the `mcp_server` object is included too.

For a failed `npm test`, the relevant part of the input might be:

```json
{
  "hook_event_name": "PostToolUseFailure",
  "tool_name": "Bash",
  "tool_input": {
    "command": "npm test",
    "description": "Run test suite"
  },
  "error": "Exit code 1\nError: Cannot find module 'express'",
  "is_interrupt": false,
  "duration_ms": 4187
}
```

A command hook such as Devon's reads this JSON from stdin.